The Clinical Trial Forecast copy-editing prompt (`copyedit_section.md`, in Anthropic's anthropics/life-sciences repository) prescribes a sentence style for Claude: one idea per sentence, 12–22 words, active voice, no filler adverbs, and abbreviations defined once in place. It also says when to use which format. Bullets are for content that is a list of facts, groundings or options, with one full sentence per bullet, and prose is used only where an argument needs it.